**People can't log in to Claude after Okta provisions them**

When people have been provisioned from Okta to Claude but can't log in, a frequent cause is that two different Okta fields are supplying their email. Typically SAML sign-in sends `user.email` while SCIM, the automatic provisioning used on Enterprise plans and eligible Console organizations, sends `user.login`. Both must rely on the same field. The admin should confirm in the Okta app that the email attribute maps to `user.email` under Attribute Mappings → To App. This problem is known as the Okta SSO/SCIM email mismatch.